**Vambe and the mid-market automation gap in Latin America**

Vambe is a small software startup from Chile that builds conversational AI for mid-sized businesses across Latin America. The Claude Platform customer case study on the company describes a gap in the market that these businesses fall into. Top-tier enterprise automation tools are too expensive and too complex for them, while basic software cannot keep pace as they grow. Their sales teams spend entire days answering the same questions, such as "What are your hours?", "Do you have this in stock?" and "How much does it cost?", instead of closing deals.

The platform addresses this inside the messaging apps WhatsApp and Instagram. It automates sales conversations, qualifies leads, schedules appointments and completes transactions there, and it connects to a business's existing customer relationship management systems (CRMs), booking tools and payment processors. According to the case study, more than 1,500 businesses across Latin America used Vambe's Claude-powered platform to automate sales conversations on those two apps.

One of the companies using Vambe is Aki KB, a Chilean storage rental company. Its response times fell from two to three hours to seconds. The Aki KB team had worried about what automation would do to its customer relationships: "One of our biggest fears was losing our personal touch—we've always been known for that." The team added that finding the right mix between technology and human service was important to it, and that "Vambe delivers that perfectly."